**The Linear inbox and starred items over GraphQL**

The `linear-api` skill in the Linear plugin of Anthropic's claude-tag-plugins repository includes a reference for the Linear GraphQL API, whose single endpoint is `POST https://api.linear.app/graphql`. Two groups of fields in that reference concern the authenticated user's personal view of a workspace: notifications and favorites.

A notification is an entry in the user's Linear inbox, and `notifications(filter, first)` returns that inbox. The reference lists six fields on the `IssueNotification` type: `type`, `readAt`, `snoozedUntilAt`, `issue`, `comment` and `actor`.

Three mutations act on the inbox. `notificationMarkReadAll(input)` marks every notification read. `notificationUpdate(id, input: {readAt, snoozedUntilAt})` works on a single notification, either marking it read or snoozing it, and its two input fields share their names with two of the fields on `IssueNotification`. `notificationArchive(id)` archives one notification.

A favorite is a starred item. `favorites(first)` lists the issues, projects and other items that the user has starred. Starring is done with `favoriteCreate`, whose input names the item through one of five keys:

```
favoriteCreate(input: {issueId | projectId | cycleId | labelId | documentId})
```

`favoriteDelete(id)` removes the star.

One general rule affects `favoriteCreate` directly. Linear mutations always want UUIDs, so an `issueId` input does not accept a human-readable identifier such as `ENG-123`. The UUID has to be fetched first, for example through `issue(id: "ENG-123")`, which accepts the readable form as a convenience.